Greg Schloemann, VP in World Wide Technology's AI Transformation Office, described Claude's effect on the sales operations team that owns WWT's quoting process. "Claude is starting to change how our Sales Ops team spends its time," he said in Anthropic's case study. He explained that the initial launch automates routine quotes, and that this frees the team's advisors for complex, high-value work that needs a human touch.